**Q: Thinking blocks on Claude Fable 5.2 started failing right after a deploy, mid-conversation. Nobody changed the prompt code. How?**

A deploy can be the cause. The Claude API's preserved-thinking check compares the `system` prompt, `tools` array and `messages` array you send with those that produced each `thinking` block. Any path that touches them between two requests of one conversation can introduce an edit, including process restarts and deploys.

Besides the request builder, review compaction or truncation, injected reminders or context, media handling, and persistence code that re-reads a stored conversation and re-renders it on resume. Also check plugin or MCP connections, sub-agent transcripts and model switching.